Felipe, a freelance designer, shuts his laptop on Friday evening and opens it at about eleven on Monday. He has set Claude to re-read his client's brand files every Monday at 9am, and those files are stored in a folder on that laptop.

His habit conflicts with a requirement of Claude scheduled tasks, which run a request at set times. For a scheduled task to use a folder on his computer, three things must hold while it runs: the computer is on, it is awake, and the Claude desktop app is open. That is how Claude can access the folder. For his weekly re-sync of /on-brand, a brand skill built in Claude Cowork, Felipe should leave the laptop on and awake on Monday morning with the app running.